**Between streaming and fast mode**

With caching, streaming and thinking display already tested on a Claude API agent, jumping to fast mode, effort, model choice, thinking off or limits on the longest task skips a step. Unless the user's request or the profile says otherwise, the next things to examine are how many tokens the model reads, how the agent loop runs and how many tokens the model writes. Those three levers are known as loop and output changes, and they need an eval like any other.